**Replacing earlier messages with a summary in the Claude beta Messages API**

A request to the Claude beta Messages API can open its `messages` with one signed block instead of the earlier messages that the block summarizes. That block is a `compaction` block, and it has to be obtained from a previous request, which compacts the entire conversation and returns the block by itself. The configuration object that produces it is `BetaCompactionConfig`.